# Q&A: The Productivity Plugin in the Claude Marketplace

**What is the Productivity plugin for Claude, in a nutshell?**

Productivity is a plugin listed in the Claude marketplace that manages tasks, plans your day, and builds up memory of important context about your work. It also syncs with your calendar, email, and chat, which its marketplace listing says keeps "everything organized and on track." Put simply, it covers three jobs: keeping track of what you need to do, helping lay out the day, and remembering work context over time. The calendar, email, and chat sync ties those jobs to the tools where your work already happens.

**I keep hearing that the Productivity plugin gives Claude a "persistent understanding" of my work. What is that actually made of?**

Three components make it up: task management, workplace memory, and a visual dashboard. The Productivity plugin's listing in the Claude marketplace says these are how it gives Claude a persistent understanding of your work. Task management takes the form of a markdown task list that Claude reads, writes, and executes against. Workplace memory is a two-tier system that teaches Claude your shorthand. The visual dashboard is the third piece, and it is initialized together with tasks and memory when you run the plugin's `/start` command.

**My impression is that the Productivity plugin is meant to make Claude feel more like a coworker than a chatbot. Is that how it's described?**

Yes, that matches the description. According to its Claude marketplace listing, the Productivity plugin has Claude learn your people, projects, and terminology "so it acts like a colleague, not a chatbot." The three kinds of knowledge named there are who you work with, what you are working on, and the vocabulary you use. The colleague comparison is the listing's own claim about the purpose of that learning: Claude picks up your working context through the plugin, and the listing presents colleague-like behavior as the result.

**Do I have to fill out some form or structured ticket to add a task in the Productivity plugin?**

No. With the Productivity plugin from the Claude marketplace, you add tasks naturally in conversation. The plugin manages a markdown task list, meaning a list written in the markdown plain-text format, and Claude reads it, writes to it, and executes against it. Once tasks are on the list, Claude tracks their status, triages stale items, and syncs with external tools. Your part is to mention the task in ordinary conversation, while the status tracking, the triage of items that have gone stale, and the syncing fall to Claude.

**Our office talks almost entirely in first names and acronyms, and I'm tired of spelling everything out. Can the Productivity plugin cope with that?**

That is the job of its memory. The Productivity plugin in the Claude marketplace has a two-tier memory system that teaches Claude your shorthand. The plugin's listing illustrates this with a sample request:

```
ask todd to do the PSR for oracle
```

In the listing's example, Claude knows exactly who, what, and which deal is meant. The sentence contains a first name, an acronym, and a one-word reference, with none of them explained, and the two-tier memory is what the listing credits for letting Claude resolve them.

**First command to run in the Productivity plugin?**

Use `/start`. In the Productivity plugin from the Claude marketplace, this command initializes tasks, memory, and the visual dashboard:

```
/start
```

Those three items correspond to the plugin's three components, which are task management, workplace memory, and a visual dashboard, so one command sets up all of them. It differs from the plugin's `/update` command, which is for quick triage of stale items and memory gap checks. The `/start` command is the one for initialization.

**I assumed that plain /update in the Productivity plugin does the deep scan of my email, calendar, and chat. Right?**

No, plain `/update` is the lighter command. In the Productivity plugin from the Claude marketplace, it performs a quick triage of stale items and checks for memory gaps:

```
/update
```

The deep scan of email, calendar, and chat belongs to a different form of the command, `/update --comprehensive`. So `/update` by itself does two things: it quickly triages items that have gone stale, and it checks for gaps in memory, the part of the plugin that teaches Claude your shorthand.

**I'm sure there are to-dos buried in my inbox and chat threads that never made it onto my list. How do I get the Productivity plugin to dig them out?**

Run the update command with its comprehensive flag:

```
/update --comprehensive
```

In the Productivity plugin from the Claude marketplace, `/update --comprehensive` runs a deep scan of email, calendar, and chat. The scan has two aims: it surfaces missed todos, and it suggests new memories for the plugin's workplace memory. Compared with plain `/update`, which handles a quick triage of stale items and memory gap checks, the comprehensive form is the one described as a deep scan across those three sources.

**Am I right that the Productivity plugin hooks into outside tools through MCP, including a project tracker?**

Correct. Users of the Productivity plugin in the Claude marketplace connect their tools via MCP, which is the connection method that the plugin's listing names. Five kinds of tools are listed: chat, email, calendar, knowledge base, and project tracker. Connecting them provides two things, automatic action item discovery and task syncing. A project tracker is therefore one of the named connections, alongside a knowledge base and the three communication and scheduling tools of chat, email, and calendar.